**Worked example: checking one connector in a child organization (Claude API, Connectors API beta)**

An administrator at a Claude Enterprise parent organization wants to know the state of members' requests for one directory connector in a linked child organization. She holds an Admin API key with the `read:org_audit` scope, created for all of the parent's linked organizations. That kind of key, like a `read:compliance_org_data` key created the same way, may read a child through the `organization_id` query parameter of the Get Connector Request endpoint.

The basic call reads the organization in which the key was created:

```bash
curl https://api.anthropic.com/v1/organizations/connector_requests/$DIRECTORY_CONNECTOR_ID \
    -H 'anthropic-version: 2026-10-21' \
    -H 'anthropic-beta: ce-connectors-2026-09-16' \
    -H "Authorization: Bearer $ANTHROPIC_API_KEY"
```

To target the child, she sets `CHILD_ORG_ID` to its UUID or its `org_`-prefixed ID and appends the parameter:

```bash
curl "https://api.anthropic.com/v1/organizations/connector_requests/$DIRECTORY_CONNECTOR_ID?organization_id=$CHILD_ORG_ID" \
    -H 'anthropic-version: 2026-10-21' \
    -H 'anthropic-beta: ce-connectors-2026-09-16' \
    -H "Authorization: Bearer $ANTHROPIC_API_KEY"
```

Had she typed the child's display name in place of an ID, the API would have returned a 400, because the value is in neither accepted format. A well-formed ID returns a 404 if it belongs to an organization that is not a child of her key's parent, or to one where the Connectors API is not available.

On success she receives an object of `type` `"connector_request"`. The sample response for this endpoint includes `status` (shown as `"approved"`), the boolean `blocked`, the timestamps `created_at`, `latest_requested_at` and `resolved_at`, the values `connector_id` and `resolution_id`, and the nested objects `directory_connector` and `resolved_by`.